**Q: Where do I set the plugin's name when I create it through the API? I don't see a name field, and I'd like to call it `PR_Review Tools`.**

Create Plugin (`POST /v1/organizations/plugins`) in the Claude Plugins API, available to Claude Enterprise organizations, has no name parameter in its body. The Plugin's `name` comes from the uploaded manifest, `.claude-plugin/plugin.json`, and so do `display_name`, `description` and `manifest_version`.

`PR_Review Tools` would be rejected as a `name`, since it contains uppercase letters, an underscore and a space. A valid `name` uses only lowercase letters (from any alphabet), digits and hyphens, and is at most 64 characters long. Other punctuation is rejected as well. Something like `pr-review-tools` follows the rules. The name must also be unique within the marketplace that the Plugin goes into.